Nothing is broken in the crossword-clue generator that a puzzle publisher runs nightly, so its developer wonders whether the fixed reasoning allowance in each Claude API request needs any attention. Every call goes to Claude Opus 4.6 with this Python argument:

```python
thinking={"type": "enabled", "budget_tokens": 10000}
```

That setting is extended thinking, and these requests are ones to migrate. The test has two parts. First, the request sets `thinking.type` to `"enabled"`. Second, it either calls Claude Opus 4.6 or Claude Sonnet 4.6, or it is moving to a Claude 4.7 or later model. On the two 4.6 models the requests still work, but extended thinking is deprecated there. On Claude 4.7 and later, `"enabled"` gets a 400 error.

The replacement is adaptive thinking, where `thinking.type` is `"adaptive"`, `budget_tokens` is removed, and `output_config.effort` sets the depth.